**Q: How do I turn on high-res images for Claude Opus 5.6? We're coming from Claude Opus 4.5, and I also want to know what it does to token use.**

There's nothing to enable, because high-resolution image support is automatic on Claude Opus 5.6. Relative to Claude Opus 4.6, 4.5 and 4.1, two limits go up:

| Limit | Claude Opus 4.6, 4.5, 4.1 | Claude Opus 5.6 |
|---|---|---|
| Long edge | 1,568 pixels | 2,576 pixels |
| Visual tokens | 1,568 | 4,784 |

The added detail has a cost: an image at full resolution can consume roughly three times as many tokens. When your task doesn't need that detail, downsample the image before you send it.